A hedge fund trader reads bond analysis between calls and often stops after the first paragraph. She is frustrated by reports that bury the verdict beneath pages of tables.

The output format of the `/analyze-bond-rv` command, in the LSEG Financial Analytics Plugin from the anthropics/financial-services repository, puts the verdict at the top. Its instruction to Claude reads: "Lead with the rich/cheap assessment and supporting evidence. Follow with spread decomposition and scenario tables." The rich/cheap assessment says whether the bond looks expensive or inexpensive, so she sees the conclusion and the evidence behind it first. The detail comes afterward: the spread decomposition into G-spread, credit spread and residual, and the tables showing results under each rate scenario. She can stop after the opening or continue into the tables to check the numbers.